**Cleaning up old callback URLs on a production Sign in with Claude app makes me nervous. If I delete two, shuffle the order, and add `127.0.0.1` for debugging, does Anthropic re-review us?**

None of those edits starts a review. On a live Sign in with Claude OAuth app (in beta), you can remove redirect URIs, reorder them, or add one on `localhost`, `127.0.0.1`, or `[::1]` without a review and without a proven domain. A redirect URI is the address that the browser returns to after sign-in, and a proven domain is one verified with a DNS TXT record.

One condition changes this. If a review is already in progress, any redirect URI change, including these, needs the app's homepage to be on a proven domain.